**What is `drop_block` doing in our compaction code?**

*Inherited a service that uses token-triggered compaction and re-adds recent turns. It contains this setting, with no comment explaining it.*

```
prefix_mismatch_behavior: "drop_block"
```

The setting handles thinking in the turns you re-add. With compaction at a token threshold (beta), the Claude API compacts when input tokens reach your trigger, and you can keep recent turns verbatim by pausing afterward and reinserting them. On models with preserved thinking, those reinserted turns do not keep their thinking. You have two ways to deal with that: strip the thinking from the turns yourself, or let the API drop it, which is what this line does. If the thinking must survive, compaction on demand can keep it under certain conditions.